The IT head of a manufacturing subsidiary wants Claude activity to reach his team's security platform. His Claude Enterprise organization is linked to the organization of the parent company, and he wonders whether each subsidiary has to switch the data access on separately.

The feature involved is the Claude Compliance API, on which security and compliance platforms build their integrations. When a Claude Enterprise organization is linked to a parent organization, the parent organization's Primary Owner enables the Compliance API, and the setting applies to every linked organization.

His request therefore goes to the parent organization's Primary Owner, who turns the API on from Organization settings > API. An access key is created on that page with "+Create key" under Keys. The Primary Owner can create a key covering every linked organization, and Owners can create keys limited to their own organization.